Documenting a bug so that it can be recreated takes numbered steps, followed by three lines: `Expected: [X]`, `Actual: [Y]` and `Environment: [Details]`. Those lines state what should have happened, what happened instead, and the environment involved. This format applies when the escalated issue is a bug, and it comes from the brief template of customer-escalation, a skill in Anthropic's customer-support plugin.